**Q: Does Claude Code GitHub Actions have to call Anthropic's API, or can the model calls go through our own cloud account?**

Claude Code GitHub Actions calls the Claude API by default, but you can route inference through your own cloud account instead. Two changes make that happen. First, set the provider input on the `anthropics/claude-code-action` step: `use_bedrock: "true"` for Amazon Bedrock, `use_vertex: "true"` for Google Cloud's Agent Platform, or `use_foundry: "true"` for Microsoft Foundry. Second, configure your cloud to trust the workflow's OpenID Connect (OIDC) token, which GitHub issues to the workflow. The workflow authenticates to your cloud with that token, so you need both the input and the cloud-side trust configuration.